**Two wordings for lowering effort in Claude Code**

If you read `you can lower effort to High` at the end of an API error, the session is being run by the Claude Desktop app. If you read `use --effort high (or the effortLevel setting)`, the session is non-interactive. Both are session-specific hints attached to one Claude Code error, "Effort isn't available with thinking turned off", which reports that a request used an effort level above `high` while extended thinking was disabled.